**Resumable Messages support by model family**

Resumable Messages, the Claude Platform beta for continuing a paused turn (header `resumption-2026-10-08`), supports fourteen models:

| Family | Model IDs |
|---|---|
| Opus | `claude-opus-5-6`, `claude-opus-5-5`, `claude-opus-5`, `claude-opus-4-8` |
| Sonnet | `claude-sonnet-5-6`, `claude-sonnet-5-5`, `claude-sonnet-5` |
| Haiku | `claude-haiku-5-5` |
| Fable | `claude-fable-5-2`, `claude-fable-5-1`, `claude-fable-5` |
| Mythos | `claude-mythos-5-2`, `claude-mythos-5-1`, `claude-mythos-5` |

Opus has the most supported versions, with four, and Haiku has one.